**"Common Build Errors" (Zoom plugin, Video SDK for Linux)**

"Common Build Errors" is a troubleshooting page for the Zoom Video SDK for Linux. It ships inside the Zoom plugin, a partner-built Claude plugin kept in Anthropic's knowledge-work-plugins GitHub repository, at `partner-built/zoom-plugin/skills/video-sdk/linux/troubleshooting/build-errors.md`. The page sorts failures into five groups: CMake errors, linker errors, header include errors, runtime errors and compiler errors. Each entry is headed by an error message or symptom and followed by a fix.